A local-events app creates one agent per region so that searches reflect where users live. The site names are all well-formed and the lists are short, yet three of the regional agents fail to save.

Web tool settings in Claude Managed Agents can also be rejected at create or update time for reasons that depend on the provider. There are three: a listed domain that Anthropic's crawler may not access, a `user_location.country` that is unsupported, and an invalid IANA `timezone`. The country message ends `not a country the search provider supports`.

`user_location` is the `web_search` setting for an approximate location. It takes a 2-letter uppercase ISO 3166-1 country and an IANA time zone name:

```json
{
  "type": "web_search",
  "name": "web_search",
  "enabled": true,
  "user_location": { "type": "approximate", "country": "US", "timezone": "America/Los_Angeles" }
}
```

The developer reads each error message, then corrects or removes the domain, country or time zone at fault.